The Pressmaster case study published by Anthropic describes the traditional thought leadership process that the startup set out to replace. It demanded weekly hour-long interviews, multiple rounds of editing and approval cycles, followed by separate repurposing for LinkedIn, newsletters and other channels. One long-form piece could run $500 to $2,000 before anyone touched distribution. Producing the full content stack took one to three weeks.